The lead agent of a pottery studio's glaze assistant reads all of `example.com`, including the hobbyist forum at `forum.example.com`. Its glaze chemistry helper should stick to reference pages, and a prompt line asking it to skip the forum is the current workaround.

Claude Managed Agents (beta, header `managed-agents-2026-04-01`) can enforce this. In a multiagent session, set `blocked_domains` on the helper, which is listed in the `predefined_agents` list of `subagents`. On its `web_search` and `web_fetch` entries, add:

```json
"blocked_domains": ["forum.example.com"]
```

The helper keeps the `allowed_domains` of the session's agent and is shut out of the named host within them, so there is no allow list to repeat. Each tool has its own list, which is why both entries need the field. A single entry can hold `allowed_domains` or `blocked_domains`, never both.